**Why does the TRES report advisor keep adding an `exportType` to its suggestions when all I asked for was the name of a report?**

It does so on purpose. The tres-report-advisor skill, in the TRES Finance plugin for Claude Code, tells Claude to always include the report's `exportType` in a recommendation. The reason is practical: users can then reference that value in the API or in their automation setup. The `exportType` is one of the values that the `availableReportTypes` call in the TRES MCP GraphQL API returns for a report, alongside `entitiesType`, when you generate it programmatically.